Encryption key events and customer-owned storage events are subscriptions available on Claude Platform that give a platform offering Enterprise Frontier Safeguards (EFS) another way to learn of key or bucket failures. Anthropic's email shouldn't be the only signal. The platform should also ask customers who have their own bucket to check that new objects keep arriving. Recovery follows the same process as for any failed key or failed bucket.